**Q: If I use `clear_at` on a system message, should I strip that message out of the history afterward to save tokens?**

There's no need. After its turn, the message stays in the history at no token cost.

The feature is called turn-scoped system messages, released in beta on September 1, 2026 behind the `mid-conversation-system-clear-at-2026-08-21` header. You set this on a mid-conversation `role: "system"` message:

```json
"clear_at": "next_user_message"
```

The message renders for the current turn only. Reminders sent this way on every turn don't accumulate, and they don't invalidate the prompt cache or later thinking blocks. You can leave each one where it is and keep appending to the conversation.